After a test project ends, Jonas has to see which key records his Anthropic organization still holds and remove the one the project used. His cleanup job is written in Go.

If those records are external keys, the beta service `client.Beta.Organization.ExternalKeys` in the Anthropic Go SDK covers both steps. `List` takes `anthropic.BetaOrganizationExternalKeyListParams`, calls GET /v1/organizations/external_keys, and returns `*pagination.PageCursor[anthropic.BetaExternalKey]`. `Delete` takes only the context and the external key's ID, and calls DELETE /v1/organizations/external_keys/{external_key_id}. Its result is `*anthropic.BetaOrganizationExternalKeyDeleteResponse`, not a `BetaExternalKey`, so Jonas stores it in its own variable. The snippet assumes an SDK client named `client` and a `context.Context` named `ctx`.

```go
var query anthropic.BetaOrganizationExternalKeyListParams
page, err := client.Beta.Organization.ExternalKeys.List(ctx, query)

deleted, err := client.Beta.Organization.ExternalKeys.Delete(ctx, externalKeyID)
```